**I committed a plugin marketplace to `.claude/settings.json`, ran `claude` with `-p` in a fresh clone, and the marketplace isn't there. No error either. Is that key only allowed in user settings?**

The location is valid. `extraKnownMarketplaces`, the Claude Code setting that registers plugin marketplaces, can go in any settings file: user (`~/.claude/settings.json`), project (`.claude/settings.json`), local (`.claude/settings.local.json`) or managed.

What you ran into is workspace trust. Claude Code honors entries in a repository's `.claude/settings.json` or `.claude/settings.local.json` only after you accept the workspace trust dialog for that folder. In a folder you haven't trusted, Claude Code ignores those entries, and that includes a `-p` run there. It shows no message when it does so, which explains the silence. Accept the trust dialog for the folder and the entries take effect.